**The unit of `ttlMs` in SEP-2549**

`ttlMs` states the time to live (TTL) of a Model Context Protocol (MCP) list or read result in integer milliseconds, so `ttlMs: 300000` means five minutes of freshness. SEP-2549, a Final proposal created 2026-04-09, chose milliseconds over seconds for two reasons. The authors wanted a single unit for every TTL across the MCP protocol, and MCP Tasks has use cases for sub-second TTLs. Integer milliseconds give the needed precision while staying simple to implement and understand. For authoritative requirements, the current MCP specification takes precedence over the proposal.